**I just started at my law school's clinic and we use the legal-clinic plugin from anthropics/claude-for-legal. When would I use `status`, and how do I call it?**

Reach for the `status` skill when you, as a clinic student, need to update your client, brief your supervising professor, or prepare a status report for a court. You name the audience as the argument to the command:

```
/legal-clinic:status client
```

```
/legal-clinic:status internal
```

```
/legal-clinic:status court
```

The first gives a plain-language update for the client, the second gives a briefing for the professor, and the third gives a formal report in caption format per local rules.